Runners who ask a marathon-training chat about their weekly mileage get bars drawn from text characters, a workaround the developer is embarrassed by. A working pattern for real charts is in the CopilotKit (AG-UI) quickstart for Claude Managed Agents (beta). That app is a personal finance assistant in a CopilotKit chat, and its custom tools render interactive charts inline in the conversation, so the chart sits among the messages. The code is at `managed-agents/copilot-kit-ag-ui` in the `anthropics/claude-quickstarts` GitHub repository and is complete and runnable. A managed session runs the agent loop server-side, the AG-UI adapter maps each chat thread to a session, and CopilotKit renders the chat surface. The developer can study how those custom tools produce finance charts and build mileage charts the same way.